**We're upgrading from Claude Sonnet 5.5 and also deploy on Amazon Bedrock. How does a schema mismatch show up on Claude Sonnet 5.6?**

That depends on the platform. In the rare case where a structured outputs or strict tool use response from Claude Sonnet 5.6 doesn't match your schema, it can carry the stop reason `schema_enforcement_failed`. Amazon Bedrock doesn't give you that stop reason; it returns an error instead, so your Bedrock path needs to handle the failure as an error.

The value will be new to your code. Claude Sonnet 5.5 doesn't return it, and neither do Claude Sonnet 5, Sonnet 4.6, Sonnet 4.5, Sonnet 4, Haiku 5.5 or Haiku 4.5. When you receive it, discard that response and retry a limited number of times.